Agent Platform caps a request payload at 30 MB, and that cap applies to Claude Models on Google Cloud (Google managed) alongside the token limit. The token limit comes from the context window: 1M tokens for Claude 4.6 and later models and for Claude Mythos Preview, and 200k tokens for other Claude models. Because the two limits measure different things, a request carrying large documents or many images might reach 30 MB first.